Before each release, Tomás reads through his team's `marketplace.json` file and every plugin folder by eye, hunting for mistakes that might keep a plugin out of claude.ai. The review is slow, and he is never sure that he caught everything.

His organization is on Claude Enterprise without HIPAA readiness enabled, so he can use the Plugins API, which is not available to Claude Platform (Claude Console) organizations. Its Validate Plugin Marketplace Repository endpoint, `POST /v1/organizations/plugin_marketplaces/validate_repository`, examines a plugin marketplace in a public GitHub repository and returns a report that answers three questions. The report says whether `marketplace.json` is well-formed. It lists which plugins a synchronization into claude.ai would skip, with the reason for each. It also identifies the plugins that have warnings.

Tomás passes the repository's `https://` address as `repository_url`, and the check runs without connecting or storing the marketplace.